**Q: I'm a brand manager, not a lawyer. My understanding is that my ip-legal profile gets a research-notes header rather than a privileged one. True?**

Yes. The `cold-start-interview` skill in Anthropic's ip-legal plugin (claude-for-legal repository) uses a role-conditional work-product header, meaning the header depends on the user's role. It tells Claude to check the profile's `## Who's using this` section and choose accordingly: a lawyer gets the privileged/work-product header, and a non-lawyer gets the research-notes header. The chosen header goes in the profile's `## Outputs` section. The skill also says not to write both variants, so your profile should contain only the research-notes version.